Nine tools come with the plugin that lets Claude users work on Framer websites from their chat. Two of the names begin with `list_`: `list_workspaces` and `list_projects`. Two begin with `create_`: `create_upload_url` and `create_project`. The other five are `exec`, `open_project`, `read_docs`, `view_image` and `submit_feedback`. Together they make up the tool list of the Framer plugin in the Claude marketplace.